`match` is the object in a Claude Tag domain entry (a Bundle's allow or block rule) that describes the requests the rule applies to. It has five fields, shown here for a default allow entry:

```json
"match": {
  "hosts": ["status.example.com"],
  "ports": [443],
  "methods": ["GET", "HEAD", "OPTIONS"],
  "path_patterns": null,
  "condition": null
}
```

A wildcard host makes the entry match subdomains, and path patterns restrict it to some paths. Only Claude Enterprise organizations can use the Claude Tag API, which is in beta.